**Is server-side fallback generally available for Claude Fable 5.2? I'd prefer not to write retry logic.**

It's in beta, on the Claude API and on Claude Models on Google Cloud (Anthropic managed). Fallback means retrying a refused request on another model after Claude Fable 5.2's safety classifiers decline it with `stop_reason: "refusal"`. There are three ways to do that:

* Server-side fallback, the beta feature on the two platforms above.
* The SDK middleware.
* A retry that you write yourself.

The first two are the alternatives to hand-written logic. Check your platform, and whether you can use a beta feature, before you choose server-side fallback.